`~/.claude.json`, the Claude Code file that stores `local`-scope and `user`-scope MCP (Model Context Protocol) server definitions, has a different path in two cases. On Windows it is `%USERPROFILE%\.claude.json`, which typically resolves to `C:\Users\YourName\.claude.json`. If the `CLAUDE_CONFIG_DIR` variable is set in your shell, the file is `.claude.json` inside the directory that the variable names.